**Quick one: what's the curl command to list skills on api.anthropic.com?**

Put your API key in the `ANTHROPIC_API_KEY` environment variable and run this against the Claude API's beta List Skills endpoint, `GET /v1/skills`:

```bash
curl https://api.anthropic.com/v1/skills \
    -H 'anthropic-version: 2026-10-21' \
    -H "Authorization: Bearer $ANTHROPIC_API_KEY"
```

Two headers are in play. `anthropic-version` is set to `2026-10-21`, and `Authorization` carries the key as a bearer token. The double quotes around the second header let the shell expand the variable. A successful call returns status 200 with a `data` array of skills, 20 per page by default, and a `next_page` token or `null`.